Among the three AWS offerings, one Mythos model can leave a slow tool call running on Amazon Bedrock alone, because neither Amazon Bedrock (bedrock-runtime) nor Claude Platform on AWS includes it in the async tools list. Microsoft Foundry splits on it too, with the Anthropic-hosted form listing it and the Azure-hosted form omitting it. The Claude API and both Claude Models on Google Cloud offerings support it. This pattern for async tools, a Messages API feature, belongs to Claude Mythos 5.